**New to this. I'm setting up the Claude Code GitHub Action manually and it says I need a secret. What secret, and do I have to have an API key?**

An API key is one of two choices. When you set up the Claude Code GitHub Action manually, you add one authentication secret to the GitHub repository, and its name depends on how you authenticate. If you use a Claude API key, create it in the Claude Console at platform.claude.com and save it as `ANTHROPIC_API_KEY`. If you would rather authenticate with your Claude subscription, save an OAuth token as `CLAUDE_CODE_OAUTH_TOKEN`; that option is available on Pro, Max, Ultra, Team, and Enterprise plans. Only one of the two secrets is needed for the repository.